Noor's platform team keeps a shared tooling folder that says which Claude Code plugins should be switched on and which extra plugin sources the team knows about. Developers bring that folder into their sessions at launch, yet Noor has also been copying the same two lists into every project to be safe.

Claude Code 2.1.45 (February 17, 2026) added support for reading `enabledPlugins` and `extraKnownMarketplaces` from directories added with `--add-dir`, the flag that gives a session an additional directory. The first setting covers enabled plugins and the second covers additional plugin marketplaces. From that version Noor could keep both in the shared folder and have developers start Claude Code with it:

```
claude --add-dir ../team-tooling
```

The release named these two settings specifically as the ones read from `--add-dir` directories.